**Adding attachments without breaking a popular tool**

Thousands of people use the note-creation tool on Amara's project-tracking MCP server, from Claude and from other clients. Her product manager wants notes to carry attachments, and the quickest route seems to be one more argument on that tool.

Uploads from Claude use File Uploads and Downloads (`io.modelcontextprotocol/files`), an experimental MCP extension in which breaking changes are expected. A tool receives a file through a file argument, a top-level argument whose object schema is marked with `x-mcp-file`. A client without the extension can't reliably fill such an argument, so adding one to a tool that people use today can break that tool.

Amara should leave the note tool alone and create a new tool that takes the file argument. Her server also needs MCP revision 2026-07-28 over Streamable HTTP alongside the revisions it serves today, and users must add the connector from the Connectors Directory.